After a sharp market move, a portfolio manager wants to see how one instrument behaved minute by minute that day, and then to place the move against its month-by-month history. She would prefer not to switch tools between the two views.

One tool on LSEG's LFA MCP Server covers both: `tscc_historical_pricing_summaries`, the only tool in the LSEG Financial Analytics Plugin's Time Series category, `~~time-series`. It returns historical pricing summaries for any RIC, an instrument identifier code. It supports two families of intervals. Interday intervals are daily, weekly and monthly. Intraday intervals run from 1 minute to 1 hour. She uses the instrument's RIC with a 1-minute interval for the close-up and the same RIC with a monthly interval for the long view.